**Q: I've written end-to-end tests for years, and clicking buttons is the easy part. Does Microsoft's Playwright MCP server give Claude any view of network traffic or the console, or a way to check results?**

It covers all three. According to the Playwright plugin's listing in the Claude marketplace, the server provides network request inspection, console message retrieval and test assertion tools for end-to-end testing workflows. The listing calls those assertion tools "comprehensive". Tab management is included as well. These four features come in addition to the page-level actions that the server offers, such as navigating to URLs, clicking elements and filling forms.